**How many routes fit on one Claude Enterprise MCP tunnel?**

*We're close to 100 routes on our tunnel. If we go over, I figure the extra ones just get ignored and the rest keep working?*

Going over is more serious than that. The maximum is 100 routes per MCP tunnel. With more than 100, the tunnel client in that tunnel stack can't connect at all, and not one of its routes works.

Count carefully, because every route is included. A route for an OAuth authorization server takes a slot like any other. For example, 98 routes for MCP servers plus 3 for authorization servers come to 101, which is over the maximum. Check the full total before you add more routes.